Gate A in the k12-check-for-understanding skill (anthropics/k12-teacher-skills, Anthropic's GitHub repository) has Claude argue the strongest case for each choice of a multiple-choice item and count the cases that survive. Exactly one survivor means the item passes. Two or more mean it is unanswerable as written, usually because the key, the intended correct answer, rests on a property that the stem (the question text) never named. The skill orders the repairs: first name the property in the stem and keep the distractor; second, remove the choice.